Where Claude's sessions run for a Claude Tag Slack workspace can be chosen in Terraform. An organization points either to one of its environments, which must be active and has an identifier beginning `env_`, or to one of its self-hosted runner pools, which must be usable by every member and has an identifier beginning `ccpool_`. A null value clears the choice. In the Anthropic Terraform provider, this identifier goes in `environment_id` under `settings` of `anthropic_beta_claude_tag_slack_workspace`.